Fleet operators who would otherwise work from exports and spreadsheets can have Claude answer from live data in their Samsara account. The connection that makes this possible is meant, according to its listing, to let a user handle everyday fleet operations in a single place. It appears among the plugins in the Claude marketplace under the name Samsara, and the product itself is called Samsara MCP.